**Q: I remember the organization cost report giving dollar amounts per day. Is that right?**

A: That's right. Get Cost Report, one of the Claude API's beta Organization endpoints, returns a report of your organization's Claude API costs in USD, and it aggregates them into daily buckets, meaning costs are grouped by day. The request is:

```
GET /v1/organizations/cost_report
```

Anthropic's API reference marks the endpoint "[Legacy]". Take care with the path, because a similarly named endpoint exists under analytics: `GET /v1/organizations/analytics/cost_report`, called Get Cost Over Time, returns cost in USD over time across a date range and is also marked Legacy.